File syncing has stopped for a design agency, and Marcus, the on-call support lead at the vendor, must write to them while engineers are still working. He wants to know what to include and in what order.

The `/draft-response` skill, in the customer-support plugin of Anthropic's knowledge-work-plugins repository, structures its outage or incident template under four labels:

```
**What happened:** [Clear, non-technical explanation]
**Impact:** [How it affects them specifically]
**Status:** [Current status — investigating / identified / fixing / resolved]
**ETA for resolution:** [Specific time if known, or "we'll update every X hours"]
```

Marcus explains the failure without technical language and describes the effect on this agency in particular. He picks one of the four statuses. Because he has no firm resolution time yet, he fills the ETA (estimated time) line with a promise to update every set number of hours.